An artifact link in a Claude data export opens only under two conditions: the user is signed in with an active Claude account that has access to the artifact, and the artifact is still available. To keep a personal copy, the user opens the artifact and then exports or downloads it, if that option is available. Such a download or export may not include the artifact's saved data.